A practice group leader drafting an AI policy hopes the tool will simply settle whether paralegals can use AI on first drafts, and which product the firm should buy. The policy-starter skill of the ai-governance-legal plugin, in Anthropic's claude-for-legal repository, tells Claude to do neither. Hard calls belong to the attorney, so "Should paralegals be permitted to use AI for first-draft work?" appears as a `[review]` item, meaning a flagged choice for a person to decide, and not as a recommended position. Claude is also told not to recommend a specific vendor, tool or consequence. Those are flagged `[review]` too, with context on what a typical decision would be, not what the user's decision should be.